**Q: If I wanted to search the toml port from code-migration-kit-with-claude-code for unfinished or odd spots, what would I grep for?**

The run1-toml Translation Rulebook (Python toml 0.10.2 to TypeScript) in anthropics/code-migration-kit-with-claude-code defines three greppable markers with an exact format. `TODO(port):` flags a deferred decision, and `PERF(port):` flags code known to be slow. Amendment A2 later added a third, `BUG(port): <repro>`, for defects in the Python source that the port reproduces. In addition, every translated file must end with a status line giving a confidence level and a count of todos:

```ts
// PORT STATUS: confidence=<high|medium|low> todos=<N>
```